**Need a starter prompt for a lit review in Claude on how AI is changing people's work. Anyone have one?**

The AI Fluency for Scientists (beta) course on Claude Academy supplies this template for use in claude.ai:

```
I'm a [your role] and my work focuses on [your research area]. Search for credible sources that show how people have used AI to transform how they work. I want peer-reviewed studies and reports from serious institutions, not blog posts or marketing.

Give me a table: what they did, what evidence there is that it worked, and a link.
```

Replace the two bracketed blanks before sending. For the research area, a good level of detail is your question, your model system and your method. A single word such as "cancer" is too vague, and a long list of specifics can bias Claude toward narrow results.